An IT administrator at a university added a new permission to the department's meeting-reporting app yesterday. The account-wide report still fails today, and Tomasz cannot see why the change had no effect.

Step two of the Zoom plugin's REST API runbook, a partner-built document in Anthropic's knowledge-work-plugins repository, deals with scope and account context. Scopes are the permissions that an access token carries. The runbook advises three things:

- Verify that the token contains the required scopes.
- For admin or account-level operations, verify the app and account permissions.
- Re-authorize after scope changes.

All three apply to Tomasz. His report is an account-level operation, so the app and account permissions need checking. Because he changed scopes, he should re-authorize the app and then verify that the token he sends to the Zoom API contains the scope he added.